# Worked example: one sublease, two routes to a structured Claude summary

The Claude Cookbook guide "Summarization with Claude" (August 2024) summarizes a sublease between Cohen Brothers, LLC and Taberna Capital Management, LLC in several ways, using Python and `claude-sonnet-5-5`.

**Route one: examples.** The multi-shot prompt, meaning one that contains sample answers, ends with a block that begins as follows, with `<example2>` and `<example3>` built the same way:

```
Use these examples for guidance in summarizing:
<example1>
<original1>
{document1}
</original1>
<summary1>
{sample1}
</summary1>
</example1>
```

No instruction said to imitate the samples' layout, yet the summary reproduced it, with sections named `<parties involved>`, `<property details>`, `<term and rent>`, `<responsibilities>` and `<special provisions>`. One part read:

```
<parties involved>
Sublessor: Cohen Brothers, LLC d/b/a Cohen & Company
Sublessee: Taberna Capital Management, LLC
Original lessor: Brandywine Cira, L.P.
</parties involved>
```

The run shows Claude generalizing from a few examples to a new input.

**Route two: a stated framework.** Guided summarization lists the categories in the prompt in place of samples. For the same sublease, the general legal prompt produced bullets under headings such as "Important Dates/Deadlines" and "Notable Clauses". A reader can find the relevant sections faster in that form and can more easily see the implications of particular line items and clauses, such as the confession of judgment provision.

The guide observes that examples could likely produce the guided route's formatted output too.

When it moves on to a sublease-specific prompt, the guide also turns the model into a function parameter, which makes it easy to choose a different Claude model according to the task:

```python
def guided_sublease_summary(text, model="claude-sonnet-5-5", max_tokens=8192):
```